# Auto memory location and prompt caching for Agent SDK fleets

The auto memory location is embedded in Claude Code's system prompt, which sits at the very start of each request. Prompt caching matches that start exactly, and the embedded paths are one reason the cache is effectively tied to one machine and directory. Agent SDK callers who run fleets of automated processes can move the auto memory location out of the system prompt to improve prompt caching across users and machines.